A file uploaded to a project or added to a chat on Claude Enterprise is protected by the organization's own key, which backups and snapshots also inherit. Work through Claude for Outlook and the other Office agents gets that protection as well. With a Security posture attestation, only its comments qualify, and everything else in the attestation falls outside the key. The feature that sets these boundaries is CMEK, short for customer-managed encryption keys.